Latency optimization on the Claude API means locating the wait first and then choosing levers (individual changes) that match it. A long prompt re-read on every call, many calls in one loop, slow tools, long output, heavy thinking and slow outliers each point to different levers. Every lever also has cases where it gains nothing or needs care, so a short list with reasons beats a complete one. One workload shape falls outside this work altogether: when nobody is waiting on the result, the right path is cost optimization (`cost-optimize`) and Batch Processing.